# Worked example: one month with a scheduled Claude Managed Agents agent

Suppose a developer wants an agent in Claude Managed Agents to produce a report once a week. The agent gathers its data with a command-line tool (a CLI) that reads its credential from an environment variable, which is a named value supplied to a running program. This walkthrough uses scheduled deployments, a public beta feature that Anthropic announced on June 9, 2026.

**Setup.** The developer creates a scheduled deployment with a weekly cron schedule, meaning a rule that sets repeating run times. No scheduler has to be built or hosted for this. The CLI's credential goes into a vault. The same release that added scheduled deployments let vaults hold environment variable credentials, so that agents can use CLIs, SDKs and other services that authenticate through environment variables.

**Week 1.** The schedule fires. The agent begins a new session and completes the report.

**Week 2.** A colleague needs a report three days ahead of the usual time. The developer triggers an extra run on demand, which scheduled deployments allow in addition to the scheduled runs.

**Week 3.** The team will be away, so the developer pauses the deployment. When the team returns, the developer resumes it, and at the next firing the agent again starts a new session for its task.

**Week 4.** The project ends and the report is no longer wanted. The developer archives the deployment.

Pausing, resuming and archiving are each available at any time for a Claude Managed Agents scheduled deployment, so the developer could have taken these steps on any day of the month.